`analyze_form.py` and `validate_boxes.py` show how an Agent Skill on Claude Platform can list bundled scripts under a "Utility scripts" heading. Every entry gives the script's name, a short purpose and the exact command. The first script extracts all form fields from a PDF:

```bash
python scripts/analyze_form.py input.pdf > fields.json
```

Its entry also shows the output format, with lines such as `"signature": {"type": "sig", "x": 150, "y": 500}`. The second script checks for overlapping bounding boxes:

```bash
python scripts/validate_boxes.py fields.json
```